Suspect parts from a nonconformance can still be at the machine, sitting in finished goods, in transit, at a customer, or already installed at a customer. The claude-for-manufacturing plugin's contract for nonconformance reports (NCRs) encodes those five places as `wip_at_machine`, `finished_goods`, `in_transit`, `at_customer` and `installed_at_customer`. Together they form the full set of values for `location`, the enum that every entry in the NCR's `containment` list must carry.